Labeling every review "positive" gets 70% right on a sentiment eval where 70 of 100 reviews are positive. A Claude API classifier scoring 74% on that set looks different once the 70% figure is printed beside it. That comparison figure is the majority-class baseline. For classification-style evals, Claude Platform's eval health checklist has the developer inspect the label distribution and publish this baseline with the model scores, under the check called class balance.